Unstructured data makes up most of what the philanthropy sector works with, a problem similar to the one investors face during due diligence. For that reason the data is "perfect for GenAI and large language models." Both observations come from Soomin Syd Kim, project director at the nonprofit Brian Impact Foundation, as reported in Anthropic's customer case study on the foundation's use of Claude.